Code execution is the capability that Anthropic named on November 5, 2025 as the replacement for the analysis tool, the earlier Claude.ai feature for writing and running JavaScript. According to that update, code execution can run all the same analysis as the older tool. It can also generate downloadable files (spreadsheets, CSVs, reports), create visualizations and handle complex multi-step workflows.